`SandboxManager.askCallbackDenyReason` is `true` on Anthropic Sandbox Runtime releases that understand an ask-callback answer of `{ allow: false, reason }`. It matters because of a change in the first release after 0.0.79. Before it, the network filter allowed on any truthy answer, such as `1`, a string or an object; it now denies those. An older release would read the deny object as an allow, since objects are truthy. Check the flag before returning the object, and return a plain `false` where it is absent.

```typescript
const deny = (reason: string) =>
  SandboxManager.askCallbackDenyReason
    ? { allow: false as const, reason }
    : false
```